**The two stdin credential flags and their side effect**

`--api-key-stdin` makes `ant`, the Claude API's CLI, take the API key from standard input. Its counterpart, `--auth-token-stdin`, does the same for a bearer token. Either flag consumes standard input in its entirety, which leaves none for a request body. The body's fields therefore have to be given as flags:

```bash
ant beta:agents create \
  --name "My Agent" \
  --model '{id: claude-opus-5-6}' \
  --api-key-stdin < key.txt
```

In this example `key.txt` holds the API key, while `--name` and `--model` carry the request body.